`slab/` and `media/` are the two prefixes to watch when an organization on Claude Platform prepares to delete the storage destination of an Amazon S3 bucket in Enterprise Frontier Safeguards (EFS, beta) customer-owned storage. Both need to be empty first, at the top of the bucket and also under `safeguards-data/`. Most of what they hold goes away on its own a few days after the retention period ends for the last data sent there. Delete nothing ahead of that point: you would lose data, and Anthropic gives no warning.